**Ramp and Expensify in the report-builder skill**

Ramp and Expensify are the sources of card spend, expense categories, receipts and reimbursements in the report-builder skill of Anthropic's Small Business plugin. The skill finds them useful for expense-side reports and for catching spend that has not yet reached the books. The two overlap on reimbursements. Claude is therefore told to choose one as the reimbursement source for each report, say which one it chose, and use the other for detail that only it holds. Payment processors such as Stripe, PayPal and Square follow the same rule.